**Federation and IAM permissions behind a refused connection**

Claude Desktop's connection to Claude Platform on AWS depends on outbound web identity federation being enabled for the AWS account and on the IAM principal holding the required IAM policy permissions. Administrators should verify both when the connection test reports that outbound web identity federation is disabled, and likewise when the test comes back with HTTP 403.